**Advisor tool and Claude Code permission rules**

The advisor tool is a server tool, meaning the API runs it and Claude Code doesn't implement it. As a result, it has no name you can reference in Claude Code permission rules or hook matchers. This sets it apart from built-in tools such as `Bash` or `Edit`, whose names are the exact strings used in those places.